The example rates in Anthropic's illustration of refusals and fallback pricing on Claude Platform are three figures in USD. Claude Opus 5.5, which declines the request, is priced at $4 per million input tokens. Claude Opus 4.8, which takes the retry, is priced at $5 per million input tokens and $25 per million output tokens. No output rate for Claude Opus 5.5 enters the calculation, because in the example it refuses before any output.